**Q: Are the issue labels in the Long-Horizon Coding Agent Demo just optional decoration I can skip?**

No. The README of anthropics/riv2025-long-horizon-coding-agent-demo says that the labels "must exist for workflows." There are three. `agent-building` shows that the agent is actively working on an issue, `agent-complete` shows that it has completed the issue, and `tests-failed` shows that tests failed during the agent build. Create them with `gh api`, substituting your own owner and repository:

```bash
gh api repos/OWNER/REPO/labels -f name="agent-building" -f color="FBCA04" -f description="Agent is actively working on this issue"
gh api repos/OWNER/REPO/labels -f name="agent-complete" -f color="0E8A16" -f description="Agent has completed this issue"
gh api repos/OWNER/REPO/labels -f name="tests-failed" -f color="D93F0B" -f description="Tests failed during agent build"
```